A sticky note full of subcommand names hangs on the monitor of a developer who builds a pet-adoption matching site. She calls the Claude API with the `ant` CLI from fish on her laptop and from bash on a Linux server, and she would like the shell to finish commands for her so the note can go.

`ant` ships shell completion scripts for bash, zsh, fish and PowerShell. The command `ant @completion <shell>` generates the script for the named shell, and she redirects the output to the file that shell uses. On the bash server:

```bash
ant @completion bash > /etc/bash_completion.d/ant
```

On the fish laptop:

```bash
ant @completion fish > ~/.config/fish/completions/ant.fish
```

Each shell gets its own script and its own destination, so she runs the bash command on one machine and the fish command on the other.